Reasoning that disappears when a conversation is passed to an Opus, Sonnet or Haiku model, or back to Claude Fable 5, can be explained by which model wrote it. Those models drop the thinking blocks. Only three other models are able to read them: `claude-mythos-5-1`, `claude-fable-5-2` and `claude-mythos-5-2`. This is the rule for thinking blocks produced by Claude Fable 5.1.